**Upgrading a history that mixes Claude Opus 5.5 and Claude Sonnet 5.5 thinking**

When one conversation holds thinking from both Claude Sonnet 5.5 and Claude Opus 5.5, moving it to Claude Fable 5.1 or Claude Mythos 5.1 preserves only half the picture: the Opus blocks are read and the Sonnet blocks are not. Four other models read both kinds. For one of them, Claude Fable 5.2, a Claude API observation on 2026-11-25 showed Claude Opus 5.5 blocks accepted with an empty `[]` report. The full set is Claude Fable 5.2, Claude Mythos 5.2, Claude Opus 5.6 and Claude Sonnet 5.6.